How often do people actually keep the edits that an AI assistant proposes? A tech lead on a mobile app team wants that as one number per developer.

Claude Code emits a telemetry metric, `claude_code.code_edit_tool.decision`, that records code editing tool permission decisions, so it shows how often developers accept or reject suggested changes. The Claude Code ROI guide by Kashyap Coimbatore Murali turns it into a tool acceptance rate by dividing the sum of accepted decisions by the count of all decisions, grouped by developer:

```
acceptanceRates = sum(claude_code.code_edit_tool.decision{decision="accept"}) by (developerId) / 
                 count(claude_code.code_edit_tool.decision) by (developerId)
```

This is pseudocode, and `developerId` in the guide's examples is `user.account_uuid`. The guide describes code edit tool decisions as a way to track developer confidence in Claude's suggestions.